A developer who already has a custom tool and wants to run it in the background while talking to the agent can leave the tool's declaration alone. Its `"type": "custom"`, `name`, `description` and `input_schema` stay as they are, as in this Python entry:

```python
{
    "type": "custom",
    "name": "deploy",
    "description": "Deploy a Git branch to staging",
    "input_schema": {
        "type": "object",
        "properties": {"branch": {"type": "string", "description": "Branch name"}},
        "required": ["branch"],
    },
}
```

What differs is the session, which is created with async tools turned on. This applies to Claude Managed Agents, in beta under the header `managed-agents-2026-04-01`.